A developer at a furniture retailer has given Claude a way to look up warehouse stock. When she asks whether a table is available, the reply contains a request for the lookup instead of a stock count, and her function never ran.

This is how tool use works in the Claude API. According to the evaluation set of the Claude Cookbook guide "Retrieval augmented generation" (July 2, 2024, written for Claude 3-era models), when Claude determines that a tool can help with a query, it constructs a tool use request, and the API response has a `stop_reason` of `tool_use`. The application then has three jobs:

1. Extract the tool input from the response.
2. Execute the tool client-side, in the application's own code.
3. Send the results back to Claude.

Her code should check for `tool_use`, run the stock lookup and return what it finds.